# What Anthropic holds for a Claude Tag workspace

Claude Tag is Claude working in a Slack workspace, and its work exists in two copies. One copy is what appears in Slack: messages, canvases, files, bookmarks, and pins. Your workspace's own retention settings govern that copy. Deleting Claude-side data leaves it untouched, and once the app is uninstalled Anthropic has no way to remove it, so it has to be deleted in Slack.

The second copy sits on Anthropic's side. For each paired workspace it includes:

- **Session transcripts**, each the record of one thread's, channel's, or direct message's work
- **Memory**, the notes Claude saves
- **Routines**, the scheduled and run-once tasks, with their instructions and run history
- **Scopes**, the workspace and channel configurations, with their custom instructions, version setting, and the bundles and access applied there
- **Bundles and connectors**, with their credentials
- **Account links** between each member's Slack and Claude accounts, with the tokens those links use
- **Published artifacts**, the pages a session published to claude.ai
- **The installation credential**, the token the app uses to read and post in Slack

A transcript is broader than the visible conversation. Besides the messages Claude was shown, their senders, and the attached files, it holds earlier versions of messages that were later edited. It also holds what Claude retrieved while working: Slack search results, messages it read in channels it belongs to, and data from connected tools. Everything Claude said and did is recorded too.

Memory comes in three kinds. Claude saves notes for each channel, workspace notes drawn from public channels, and separate notes for each direct-message conversation.